**One user, three open chat threads with Claude. How many fallback state objects? PHP.**

Three. `BetaFallbackState` is scoped to the conversation, so each thread gets its own `new BetaFallbackState()`, even when the same person owns all of them. The class is the state object for `RefusalFallbackMiddleware`, the Anthropic PHP SDK's client-side retry of refused `->beta->messages` calls on providers without server-side fallbacks. Both come from `Anthropic\Lib\Middleware`.

```php
use Anthropic\Lib\Middleware\BetaFallbackState;

$state = new BetaFallbackState(); // one per conversation
```

Pass a thread's object as `requestOptions: ['fallbackState' => $state]`. On `MantleClient` and `Foundry\Client` this SDK retry isn't available, and the retry is yours to write.